In an onboarding checklist shown inside Claude, Mei ticks off "Visited the setup guide" as soon as her link request comes back successful. Some customers say the step got checked although no page ever appeared.

The checklist is an MCP App from a Connectors Directory connector, and its guide link is allowlisted in **Allowed link URIs** and sent on a click, so the `ui/open-link` request bypasses Claude's **Open external link** modal. A bypassed request resolves successfully once the open has been attempted. The response says nothing about whether the browser actually opened the tab, so it can't serve as confirmation that the user reached the destination. Mei should stop tying the checkmark to that response. She could, for example, let customers mark the step as done themselves after reading the guide.